Positions are the unit of the prompt cache lookback: a `cache_control` breakpoint walks backward through at most 20 of them in search of an earlier cache entry. On the Claude API, a run of consecutive `tool_use` blocks takes up a single position, and a run of consecutive `tool_result` blocks takes up one as well. A turn with many parallel tool calls therefore leaves the previous request's entry inside the window. More than 20 positions of other content, such as long sequential tool loops, can still push it out.